A flat list of subtask strings, a journal kept in a local JSON file, and a subtask limit that applies only to each Workflow call are enough to demonstrate multiagent fan-out on the Claude API. The Python orchestration mode example stops there deliberately. Teams taking it to real workloads would typically address each of those points in turn, and the corresponding upgrades in a production harness are named sandboxed orchestration scripts, durable journaling, and budget enforcement.